**Which environment variable holds which ID?**

Deploying the Python Okta federation example for the Claude API means mapping each identifier to a variable that the code reads for `WorkloadIdentityCredentials`, the SDK's Workload Identity Federation class. The rule's ID, `federation_rule_id`, comes from `ANTHROPIC_FEDERATION_RULE_ID`. The organization's, `organization_id`, comes from `ANTHROPIC_ORGANIZATION_ID`. For `service_account_id` the variable is `ANTHROPIC_SERVICE_ACCOUNT_ID`, and `workspace_id` is fetched through `os.environ.get` from `ANTHROPIC_WORKSPACE_ID`. The address for Okta token requests is assembled separately:

```python
f"{os.environ['OKTA_ISSUER']}/v1/token"
```

Its base is `OKTA_ISSUER`.